**Is self-hosting required to reach a private MCP server?**

It isn't. Consider an MCP server placed in front of an internal API or a database behind your firewall. A Claude Managed Agents (beta) session running in Anthropic's cloud sandboxes can reach it, and so can a self-hosted session, which is also free to use public MCP servers. The feature that lets Anthropic reach such a server in your network is the MCP tunnel.